Access-removal requests in the Claude Admin API, for example taking a member out of a workspace, need their outcome confirmed every time, because a failed request leaves the access in place. Three routine practices go with that check: audit member roles and permissions regularly, delete pending invites that you no longer need, and archive workspaces that are unused.